A bookkeeper who serves three restaurants wants Claude to read from an invoicing app that one client uses. She expects a long setup project and wonders where it starts.

It starts with a lookup. The build-connector skill in Anthropic's Small Business plugin makes an existing Claude connector or MCP server the first choice, always, provided one exists in the Claude connector directory (or the MCP registry) and covers the need. The skill gives three reasons: someone else maintains it, it survives vendor API changes, and there is nothing custom to break.

If the invoicing app has such a connector, the work is short:

1. Install it.
2. Authenticate.
3. Verify scope.

The skill says this usually takes minutes. Its other paths, starting with Zapier, apply only when the directory has nothing.